Priya is the IT administrator for a cosmetics brand. The warehouse team has asked her to get their ShipHero data working inside Claude, and before she promises a date she wants to know what has to be in place first and what the connection actually talks to.

The plugin in question is ShipHero MCP, listed in the Claude marketplace on claude.com. It connects to the ShipHero Public API, the programming interface through which the plugin reaches ShipHero. Its stated requirement follows from that: a ShipHero account with API access enabled. Having an account is not enough if API access is turned off. Priya's first step is therefore to confirm that the brand's ShipHero account has API access enabled. After that, a user signs in with ShipHero credentials and picks read-only or read-write access during authorization.